**Worked Example: A Sprint Analysis Request in LaunchNotes Graph**

Consider an engineering manager in the position that LaunchNotes COO Jake Brereton described. Macroeconomic belt-tightening hit middle management in product engineering especially hard, he said, and many managers who once oversaw five people now manage fifteen while owing the same quality of leadership and results. Suppose this manager wants an analysis of a sprint and uses Graph, the developer productivity product that LaunchNotes built on Claude in Amazon Bedrock.

CEO Tyler Davis said that "Graph functions as an ETL platform with Claude managing the data pipelines." ETL stands for extract, transform, load. In his example, the request proceeds this way:

1. The engineering manager asks Graph for sprint analysis.
2. Graph creates a pipeline for the request.
3. The pipeline pulls data from Linear and GitHub.
4. The pipeline processes that data.
5. Graph delivers the results.

The same manager has other recurring work that Graph covers. Anthropic's case study of LaunchNotes says that Graph generates customized, up-to-date release notes and technical docs in seconds, and that it provides shared context for team meetings with no manual preparation.

On the infrastructure side, Davis credited Amazon Bedrock with deeper integrations into LaunchNotes' database and search infrastructure, which let the company scale real-time updates more efficiently. He also said that cross-region inference allowed LaunchNotes to maintain true high availability.

Davis stated that the company's goal is to help engineering managers anticipate and prevent problems before they escalate, and that Graph turns hours of manual analysis into instant insights.